**For a $25 cap on a Claude Managed Agents session I just send `"amount": 25`, right?**

No, both the unit and the type are different. In a Managed Agents session budget (the hard spend cap, beta `managed-agents-2026-04-01`), `max_list_cost.amount` is counted in minor units, meaning cents, and is sent as an integer written inside a string. A $25.00 cap is `"2500"`, and a $40.00 cap is `"4000"`. In the JSON body of `POST /v1/sessions`, the $25.00 version looks like this:

```json
"budget": {
  "type": "limit",
  "max_list_cost": { "amount": "2500", "currency": "USD" }
}
```

To convert from dollars, multiply by 100 and put quotes around the whole number.